**Absent, empty, and null: how three Claude SDKs represent "no credential"**

A missing value can be written as null, as an empty string, or as an explicit wrapper type. The Claude SDK releases for API version `2026-10-21` define these cases precisely, and the rules differ by language.

In PHP, `Anthropic\Client` accepts at most one of `apiKey`, `authToken`, and `credentials`, and more than one throws `\InvalidArgumentException`. What counts toward that limit is anything other than `null`. An empty string is a passed value, which has a practical result:

```php
$client = new Client(apiKey: ''); // sends no credential
```

Ruby treats a `nil` argument to `Anthropic::Client.new` as not passed. A call that supplies `api_key:` with a real key and `auth_token: nil` therefore uses the key, whereas two non-`nil` values among `api_key:`, `auth_token:`, `credentials:`, and `config:` raise `ArgumentError`. Platform clients in the Ruby SDK keep separate rules. For environment variables, Ruby now regards an empty `ANTHROPIC_API_KEY` or `ANTHROPIC_AUTH_TOKEN` as unset and continues its search: key, token, `ANTHROPIC_PROFILE`, the workload identity federation variables, then the active profile on disk. Earlier versions stopped at an empty `ANTHROPIC_API_KEY`, which hid the token and every later option.

Java v3 expresses absence in the return type. On `AnthropicBackend`, `apiKey()` and `authToken()` returned a `String` in v2 that was `null` when the backend had no credential of that kind. Each now returns `Optional<String>`, matching `apiKey()` on `AwsBackend` and `BedrockMantleBackend`:

```java
Optional<String> token = backend.authToken();
if (token.isPresent()) {}
```

The same change applies to `apiKey()` and `awsCredentialsProvider()` on `BedrockBackend`, `filename()` and `mimeType()` on `McpResourceFile`, `detail()` on `CredentialSource`, and `body()` on `HttpRequest`.